**Choosing a Zoom Video SDK sample by framework**

The framework decides which official Zoom sample and branch to open, according to the Zoom plugin for Claude. A Next.js project on the App Router uses the `app-router` branch, and one on the Pages Router uses `pages-router`; both belong to videosdk-nextjs-quickstart. Vue or Nuxt work starts from `main` of videosdk-vue-nuxt-quickstart, while React work starts from `main` of videosdk-react. For vanilla JavaScript or TypeScript, the branch is `master` rather than `main`, in videosdk-web-sample.